**How the model learns which of your functions it may call**

An inventory lookup or a weather function in your application can be made available to the model through the Claude API, so that a reply names a function and its parameters where it would otherwise be prose. For that to happen, you describe every function with a JSON schema, and the decision about when and how to call it rests on those descriptions. The feature is called tool use. If the JSON coming back has to match the schema given in your input parameters, the option that does this is tool use's "strict" mode.